`.mcpb` and `.dxt` files are local files from which Claude Desktop could install connector extensions. On third-party (3P) deployments, Claude Desktop v1.15200.0, released on 2026-06-23, removed support for installing connector extensions from these local files. That release also published the v2 bootstrap-response JSON schema for 3P deployments. The v2 schema uses a nested format, and the earlier v1 schema, which is flat, remained supported.